**Field names by SDK for the checks before a Claude Tag channel removal**

Two checks come before a channel is deleted with the Claude Tag API, and the fields they use are spelled differently across SDK languages. The API is a beta feature for Claude Enterprise organizations only, with the beta header `experimental-claude-tag-2026-10-21`.

| Purpose | Default name | C# and Go | Java and PHP |
|---|---|---|---|
| Whether Claude is on | `enabled` | `Enabled` | `enabled` |
| Inherited-value option on List Slack Workspaces | `include_inherited` | `IncludeInherited` | `includeInherited` |

*The on/off field on the channel.* Find the channel's ID, which starts with `slch_`, and set this field to `false`. The API usually refuses to remove a channel while Claude is on there, which protects channels in use. An organization with a restricted compliance configuration, such as zero data retention, cannot change the setting. It only looks up the ID, and removal works even with Claude on.

*The on/off field on the workspace.* A removed channel keeps no settings of its own and inherits whether Claude is on, for example from its Slack workspace. If Claude must stay off, call List Slack Workspaces with the inherited-value option set to `true` and locate the channel's workspace. A value of `true` for the workspace's on/off field means removal would switch Claude back on, so the channel should be kept.

*Where the table does not help.* The workspace check is insufficient for a channel shared across an Enterprise Grid. When Claude must stay off in such a channel, keep it in Claude Tag and limit Claude in it. Removing a Grid-shared channel can also leave its memory and other data behind.